Marcus wants a weekly chart of how many Claude Managed Agents sessions his logistics team opens, changes and puts away. He planned to parse URLs out of proxy logs.

OpenTelemetry spans from the Anthropic SDK and the Claude API name each Sessions API call already. The session-level names are:

| Span | Endpoint |
| --- | --- |
| `anthropic.sessions.create` | `POST /v1/sessions` |
| `anthropic.sessions.list` | `GET /v1/sessions` |
| `anthropic.sessions.retrieve` | `GET /v1/sessions/{session_id}` |
| `anthropic.sessions.update` | `POST /v1/sessions/{session_id}` |
| `anthropic.sessions.delete` | `DELETE /v1/sessions/{session_id}` |
| `anthropic.sessions.archive` | `POST /v1/sessions/{session_id}/archive` |

Marcus counts spans by name. An update uses `POST`, and archiving has a name separate from deleting. Because both the SDK (`CLIENT`) and the API (`SERVER`) emit these spans, he filters on one kind so that each request is counted once.